**Virtual Audio/Video (Injection) on Linux in the Zoom plugin**

"Virtual Audio/Video (Injection) (Linux)" is an example page for the Zoom Video SDK on Linux. It belongs to the partner-built Zoom plugin in Anthropic's `knowledge-work-plugins` GitHub repository, at `partner-built/zoom-plugin/skills/video-sdk/linux/examples/virtual-audio-video.md`. The page recommends injection when a bot participant has to put generated or prerecorded media into a session. It names two cases: a bot that plays a pre-recorded clip into the session, and a bot that generates audio/video programmatically.